**`TaskOutput` (removed tool, Claude Code and the TypeScript Agent SDK)**

`TaskOutput` was a built-in tool that retrieved output from a background task, whether the task was still running or had completed. Claude Code v2.1.277 removed it, and its input type `TaskOutputInput` was removed at the same time. Its job now belongs to the `Read` tool, which Claude uses to open the background task's output file. Old permission settings give no signal about the change: if a `disallowedTools` entry or a deny rule still names `TaskOutput`, it is ignored and no warning appears.